The plugin-dev toolkit's server types reference maps four HTTP status codes to a first troubleshooting step for HTTP MCP (Model Context Protocol) servers in Claude Code plugins. A 401 means check the authentication headers. A 403 means verify permissions. A 429 means implement rate limiting. A 500 means check the server logs. For timeout issues, the reference advises increasing the timeout if needed, checking server performance and optimizing tool implementations.